**A search that sometimes gives snippets and sometimes only file names**

Hiro's support assistant, written with the TypeScript Agent SDK, looks things up in a project of troubleshooting guides. His sidebar shows the passages found, but on some runs it has nothing to draw and he suspects a bug.

The behavior belongs to the `project_search` method of the `Projects` tool, which has two modes. When the project's index is available, it returns RAG (retrieval-augmented generation) `hits` along with `rag: true`, and each hit may have `name`, `doc_uuid` and `text`, all optional. When the index isn't available, the method falls back to `docs`, a plain list of paths.

```typescript
function show(out: ProjectsOutput) {
  if (out.method !== "project_search") return;
  if (out.rag) {
    for (const h of out.hits ?? []) console.log(h.name, h.doc_uuid, h.text);
  } else {
    for (const path of out.docs ?? []) console.log(path);
  }
}
```

Hiro's sidebar can branch on `rag` and list the paths in the fallback case.